`terminal_reason` on the Python Agent SDK's `ResultMessage` states why the query loop ended. Values include `"completed"`, `"max_turns"`, `"api_error"`, `"aborted_streaming"` and `"aborted_tools"`. The two aborted values mean the turn was aborted before completing; common causes are `interrupt()` and a permission callback that returns `PermissionResultDeny` with `interrupt=True`. The field is `None` on CLI versions that predate it, on results from local commands such as `/voice` or `/usage`, which bypass the query loop, and on synthesized error results emitted when the session fails fatally.